**Q: Some of my client's alternatives sit at the custodian and we also have an alts platform. How does `/pre-meeting` handle the two?**

Alternative investments among a custodian's positions aren't held away. The held-away alts check in the `/pre-meeting` skill of Claude for Financial Advisors returns a count or the platform's own totals, not fund names, so the two can't be matched fund by fund. Claude is told to note the custodian's alternatives on the held-away alts line, cite both systems, and never add the custodian's alternatives to the check's figures. If no alts platform was read in the check, that line isn't written, and the custodian's alternatives are listed with its other holdings, cited to the custodian.